**curl example: Get Claude-generated file metadata**

"Get Claude-generated file metadata" in the Claude Compliance API can be called from the shell with curl:

```bash
curl https://api.anthropic.com/v1/compliance/apps/chats/generated-files/$CLAUDE_GEN_FILE_ID \
    -H 'anthropic-version: 2026-10-21' \
    -H "Authorization: Bearer $ANTHROPIC_COMPLIANCE_API_KEY"
```

The variable `$CLAUDE_GEN_FILE_ID` supplies the id of a file that the assistant created via tool use. The `anthropic-version` header is set to `2026-10-21`, and the compliance API key in `$ANTHROPIC_COMPLIANCE_API_KEY` is passed as a Bearer token in the `Authorization` header.